Preparing a kickoff for a ski-resort concierge bot on Claude Platform, a developer jots down three unknowns about using the resort's own encryption key: who is allowed to configure it, which cloud may hold it, and whether the workspace can be one that keeps no data.

All three concern customer-managed encryption keys (CMEK), where Anthropic encrypts certain data at rest with a key the customer controls. On Claude Platform, setup requires someone with the Organization Admin role. The key may live in any of three services: AWS KMS, Google Cloud KMS, or Azure Key Vault. The third answer is no, because a workspace with a key must retain data. The developer invites an Organization Admin to the kickoff, picks the key service the resort already operates, and plans for the keyed workspace to retain data.